**Can you use Claude Duet? A decision guide for the research preview**

On October 21, 2026, Anthropic's Claude changelog reported that Claude Duet had opened as a research preview, marked Beta. Duet is a new app with Claude as a proactive agent. The following checks reflect the terms announced on that date.

**Step 1: Check the account type.** The preview is listed for individual accounts.

**Step 2: Check the plan.** Three plans qualify: Pro, Max, and Ultra.

**Step 3: Check the country.** Access starts with subscribers in the US.

**Step 4: Expect a waitlist.** Holding a qualifying plan is one condition, and the waitlist is another. Anthropic grants access to the preview by waitlist, so a US subscriber on Pro, Max, or Ultra goes through it as well.

**Step 5: Consider usage.** While the research preview lasts, Duet is included in those three plans and shares their usage limits. A Pro subscriber's use of Duet falls under the Pro limits, and the same logic applies to Max and Ultra.

**Step 6: Choose where to use it.** Duet can be reached in two ways:

| Route | Where |
|---|---|
| Web | claude.ai |
| Standalone app | iOS and Android |

A subscriber who prefers not to install anything can use claude.ai, and one who wants Duet on a phone can pick the standalone app.